**What if the service behind my Claude Code HTTP hook breaks?**

*Our team checks commands through a webhook. If that hook fails, can I control whether Claude's action still goes ahead?*

Yes, through the optional `onFailure` field on the HTTP hook (the handler with `"type": "http"`). It accepts two values, `"continue"` and `"block"`, and determines whether the action that triggered the hook proceeds when the hook fails. For a command-checking service where an unchecked action shouldn't run, `"block"` is the value to set. Check versions across the team first, because `onFailure` requires Claude Code v2.1.295 or later.

```json
{
  "type": "http",
  "url": "https://hooks.example.com/pre-tool-use",
  "onFailure": "block"
}
```